Monitors, dashboards and vendors that belong to the user get no free pass in one review offered through the Claude marketplace. Any party able to cause or conceal the problem is tested against a record outside that party's control, the user's own tools included. This cross-checking is how Lex's plugin "What If the Detective Built This" describes its method in its claude.com listing.